**Q: We turned on server-managed settings for Claude Code, so I assume our MDM policy is now ignored completely. Right?**

Not completely. Server-managed settings (set in the claude.ai console on Team and Enterprise plans) outrank endpoint-managed settings (MDM, registry or a managed settings file), and by default Claude Code reads most keys from one selected managed source. Per-key exceptions include:

- Cross-source lock keys, a small set such as the sandbox allowlist locks
- The `env` block, which mostly merges per variable (v2.1.223 or later)
- `allowedProviders`, where a list set on the machine and a server-managed list combine (v2.1.285 or later)
- Login keys such as `forceLoginOrgUUID` and `forceLoginGatewayUrl`
- `customHeadersHelper`, `enforceAnthropicSignIn` and `allowedAdminConsoleOrgUUIDs`

These keys have their own rules for which sources supply them.